An engineering manager notices that Claude Code's Code Review has gone quiet about type mismatches on her team's pull requests. The team had been treating those comments as a stand-in for running the type checker, and she wonders whether the reviews have become less careful.

The shift was intended. Claude Code 2.1.353 (December 18, 2026) changed Code Review to stop looking for errors that a compiler or type checker would catch. The aim was to focus its comments on bugs that show up when the code runs.

For her team, the two jobs are now separate. The compiler or type checker has to be run to find the errors that belong to it, and Code Review is the tool to read for runtime bugs. A review with no comments on types doesn't show that the code passes a type check.